Your model gateway may accept requests in the `rawPredict` style of Claude Models on Google Cloud (Google managed), yet a self-hosted Claude Managed Agents server authenticates to it with the gateway's credential, never a Google one. The `inference.credentials` block therefore stays as it is. Two constraints apply to the `gateway` block: `url` is the gateway's `rawPredict` route and has to finish with `/{model}:rawPredict`, and no `model_map` value may include a colon. Select this behavior with `inference.provider` set to `gateway` and `inference.gateway.format` set to `vertex-raw-predict`.